An esports league's developer tells the tournament team that Claude's reach in Slack is frozen for the finals. A day later, Claude can use a new plugin in the broadcast channel, although no attachment changed.

Someone edited a Claude Tag Bundle, the package that holds things such as instructions, repositories, plugins, credentials, and domains. Claude Tag read-only mode doesn't fully lock the access that Bundles give. In claude.ai, an organization owner or a Claude Tag admin can still create a Bundle or change what it holds, and some other people can make limited changes. A channel's own Bundle can also be edited by people who can edit that channel. Any of these edits can affect what Claude can use in a channel, so a real freeze needs those people's agreement. The Claude Tag API is a beta for Claude Enterprise organizations only.